The finance lead at a wedding-planning app approved paid test runs for only one of three suggested Claude API cost changes. Now the developer has to report on all three without passing off forecasts as results.

The `/claude-api cost-optimize` workflow reports the two cases differently. The change that was applied and measured gets expected versus measured cost per task, plus whether the pass rate held. A change whose measurement runs weren't approved stays a proposal, carrying its expected savings and its published quality cost. The same holds for a tradeoff lever, such as lower `effort` or a cheaper model, that still needs an eval. Published figures from Anthropic's runs are directional, not guarantees, so only the measured change gets numbers that are known to hold for this app.